Neither a raw JSON replacement nor a forced omission succeeds for two particular fields of a Messages request in the Anthropic Java SDK. Overriding one with a `JsonValue` leads to an `AnthropicInvalidDataException` from `create()` and from `createStreaming()`, because the SDK reads the field before the request goes to the Claude API. Removing one with `JsonMissing.of()` is no better, since each of those methods then throws an exception. The two fields are `model` and `maxTokens`. When the aim is a model that has no constant, the `of()` method of the enum-like `Model` class is the supported route.